**Q: I benchmarked a Claude API latency change at midnight, then again the next afternoon, and the savings didn't match. Did I break something?**

Not necessarily. The number of seconds a latency change saves depends on five things: the model, the workload, traffic load, time of day and the network. Your two runs differed in time of day, and traffic load or network conditions may have differed too. This is also why the stated expectation for any lever gives only a direction. You can expect, for instance, that removing uncached input tokens lowers time to first token, but that expectation carries no figure for how much. The size has to come from timing the change on your own workload, alongside an eval.